**Thinking as Claude's scratch paper**

Thinking is a Claude Platform feature that separates working from answering. A supported model, such as Claude Opus 5.6, first reasons through the problem the way a person jots on scratch paper, and then writes its reply. The two parts stay apart in the response. The reasoning is returned in thinking blocks, which are content blocks with `"type": "thinking"`, and these come ahead of the block that holds the answer. A thinking block carries a summary or no text at all, never the raw thinking.